A measured latency search, the staged comparison of many latency changes to a Claude API workload on an eval, selects two results. One is the best result that costs no more than the workload costs today. The other is the best result that stays within the cost limit per task. Both are chosen after combinations of changes have been tried, and both move on to the remaining stages.